Access to your domain's DNS records is something to confirm before publishing a Sign in with Claude app (beta), unless your organization proved that domain earlier. The domain in question belongs to the app's homepage. It has to be yours: a site served from a domain that a hosting service shares among its customers doesn't qualify. If the OAuth app has no homepage yet, enter one in the Claude Console through the **Prove your domain** step or on the **Appearance** tab.